**Why does everyone install Guzzle next to Anthropic's PHP SDK? Do I have to register it with the client somehow?**

No registration is needed. The Anthropic PHP SDK talks HTTP through PSR-18, a standard interface for PHP HTTP clients, and it discovers an installed PSR-18 client on its own. Guzzle is a recommendation, and the reason is streaming. To hand you Claude's events as they arrive, the SDK needs a client that returns the response body incrementally. When Guzzle is the client it discovers, the SDK configures it for streaming automatically. Another PSR-18 client can be discovered too, but if it buffers the body, a stream's events all appear together when the response completes.